In a monorepo, Rafael wrote "never force push" in a CLAUDE.md file inside the `payments` subdirectory. He starts Claude Code from the repository root, lets it run without routine prompts, and assumes the automated safety check knows his rule.

That assumption doesn't hold. In Claude Code's auto mode, the classifier that reviews tool calls reads the CLAUDE.md content that loads at launch. Files that load on demand, such as a CLAUDE.md in a subdirectory of the working directory or a path-scoped rule, aren't added to that content when they load. Rafael should move the instruction to the project-root CLAUDE.md, where it steers both Claude and the classifier:

```
never force push
```

Rules that apply across projects, such as trusted infrastructure, belong in the `autoMode` settings block instead.